**The team-chat skill's recommended flow for LLM integration**

The team-chat skill of the partner-built Zoom plugin (GitHub repository anthropics/knowledge-work-plugins) recommends a five-step flow for integrating an LLM, or large language model, with Zoom Team Chat:

1. Receive the `bot_notification` event.
2. Extract the user text and the channel context.
3. Classify intent with the LLM.
4. Execute safe backend actions.
5. Send a structured response back to Team Chat.

The LLM appears at the third step, after the text and context have been extracted and before any backend action runs.